A grading assistant for a programming course runs student submissions through a slow autograder. Its loop keeps a table of active jobs and throws an exception if Claude asks to pause while that table is empty, on the assumption that this can't happen.

It can. The assistant uses async tools on the Claude Messages API with `claude-sonnet-5-5` and declares the wait tool (`wait_20261101`), which lets Claude pause until a running call's result arrives. Once that entry is in `tools`, Claude can call `wait` in any response, even when no call is running. The response has a `stop_reason` of `tool_use` and a block like this:

```json
{ "type": "tool_use", "id": "toolu_02", "name": "wait", "input": { "timeout_seconds": 120 } }
```

The application has to answer such calls with a `tool_result`, so the empty-table branch needs a reply in place of the exception. The SDK's tool runner doesn't support async tools, so this belongs in a hand-written loop.